Serena, according to its listing in the Claude plugin marketplace, "transforms Claude into a powerful coding agent with IDE-like capabilities." As an MCP server, it supplies semantic code retrieval and editing tools that operate at the symbol level, meaning on named elements of code such as classes, functions and methods. The listing states that working at this level allows Claude to navigate large codebases without reading entire files.